While building a desktop bug-reporting tool, a developer has turned a PNG screenshot into an encoded string and now has to place it in a request to Claude. The open question is where the string and the file format belong.

The Claude Messages API accepts this as a base64 image block, a message piece that carries the picture inline. The outer object has `"type": "image"` and a `source`. Inside `source` go three fields: `"type": "base64"`, the `media_type` (here `"image/png"`), and `data`, the encoded string. Both `media_type` and `data` are nested in `source`. With the Python SDK, where `image_data` holds the encoded screenshot:

```python
import anthropic

client = anthropic.Anthropic()
response = client.messages.create(
    model="claude-opus-5-6",
    max_tokens=16000,
    messages=[{
        "role": "user",
        "content": [
            {"type": "image",
             "source": {"type": "base64", "media_type": "image/png", "data": image_data}},
            {"type": "text", "text": "What's in this image?"}
        ]
    }]
)
```